It's Tomás's first week using Claude at a small marketing agency. Coworkers talk about getting campaign briefs that draw on the agency's systems, but he doesn't know what to add first or how to link his tools, and he has been copying material into the chat by hand.

The `/setup-claude` command is meant for people in his position. It walks someone new to Claude through setting up a first plugin and connectors. A plugin is a single package holding the skills and connectors for a role, and connectors link Claude to the tools a team uses.

```
/setup-claude
```

Anthropic publishes pre-built plugins for roles like Sales, Finance, Legal, and Marketing, so Marketing is the natural pick for Tomás. Its skills start as generic templates, and he can customize them afterward with the agency's tools, standards, and reference material.